**How `otlpProtocol` applies to Code sessions and the app stream**

`otlpProtocol`, the telemetry transport key in Claude Desktop on third-party (3P), applies per session type. Code sessions export to the OpenTelemetry collector over the protocol as configured, including `grpc`. The desktop application's own event stream, whose `service.name` is `claude-desktop`, always exports over `http/json`, whatever the key says. With the setting below, Code sessions use gRPC and the `claude-desktop` stream still uses JSON over HTTP:

```json
{
  "otlpProtocol": "grpc"
}
```